**Questions about behavior that self-hosted Claude Managed Agents does not announce**

*My session shows a model ID that my agent never named. What happened?*

If the server uses the `anthropic` inference provider (the Claude API), a fallback model probably wrote the most recent reply. In that case, retrieving the session displays the fallback model's ID in place of the agent's. There is no event for this, so the retrieved session is the place to look.

*Why would another model answer at all?*

On `anthropic`, the server requests server-side fallback unless told otherwise. When a safety classifier declines a request, another Claude model chosen by Anthropic can respond, and it might be less capable than the agent's own. Agents that pin a region are excluded from this default.

*We changed providers and our agents still show their pinned region. Is it enforced?*

No. An agent that pinned its region with `inference_geo` while the server was on `anthropic` keeps running and keeps showing that value, yet the server ignores it and issues no warning. Whether the new provider operates in that region has to be verified ahead of the switch.

*An agent has `speed` set to `"fast"` and saved successfully. Is fast mode guaranteed to work?*

A successful save does not prove that the provider serves the model in fast mode. If it does not, the agent's turns can fail. Set the field (`Speed` in C# and Go) only when two things hold: the server accepts fast mode for the model, and the provider serves that model in fast mode. Otherwise omit it.